**Q: I run a small bookkeeping practice and I'm curious about the Intuit Accountant Suite connector. What does it actually bring into Claude, and what's the supposed payoff for a firm like mine?**

It brings two things into Claude: your client books and your firm permissions. The books are the QuickBooks records you keep for clients, and the permissions come along with them. As for the payoff, the connector's listing in the Claude marketplace says the result is that "your firm gets routine work done faster and has more capacity for advisory." That benefit is the listing's own claim. Its reasoning is that finishing routine bookkeeping sooner leaves the firm more room for advisory work with clients.